**`McpClient.sync` with `StdioClientTransport` in Java**

`McpClient.sync(...)` builds a synchronous Java client for the Model Context Protocol (MCP) on top of a transport. For a STDIO server such as the Spring AI weather server (protocol version 2025-11-25), the transport is a `StdioClientTransport`, created from `ServerParameters` that hold the launch command and from the mapper returned by `McpJsonDefaults.getMapper()`. A call to `initialize()` follows the build.

```java
var stdioParams = ServerParameters.builder("java")
  .args("-Dspring.ai.mcp.server.stdio=true", "-jar", "/ABSOLUTE/PATH/TO/PARENT/FOLDER/mcp-weather-stdio-server-0.0.1-SNAPSHOT.jar")
  .build();

var stdioTransport = new StdioClientTransport(stdioParams, McpJsonDefaults.getMapper());

var mcpClient = McpClient.sync(stdioTransport).build();

mcpClient.initialize();
```